**Questions and answers: where L'Oréal uses Claude**

*In what ways does L'Oréal use Claude?*
The Claude Platform case study on L'Oréal names two primary ways. One is inside AI assistants that require high-quality reasoning. The other is across the software development lifecycle, through tools like GitHub Copilot and Claude Code.

*Why did reasoning quality matter to L'Oréal?*
Its complex analytical and financial tasks involve math, coding and SQL generation. The need was particularly strong in conversational analytics, meaning applications where employees ask a question in natural language and receive accurate insights.

*What role does Claude play in conversational analytics?*
Claude is the main orchestrator of 15+ specialized agents that together transform questions into insights and visualizations. Based on the user's question it decides which agents to engage, then coordinates their work and synthesizes the results into a clear answer with supporting visualizations.

*Which data does the system reach?*
It queries L'Oréal's Beauty Tech Data Platform in natural language, and it manages user identity and access controls at the same time.

*How far along was the Claude Code work?*
It was in early testing with 30 to 50 developers. The case study reported that the results for engineering productivity were promising.

*What business goals stood behind the effort?*
L'Oréal wanted to raise productivity by removing repetitive tasks so that employees could focus on higher-value work. It also aimed to shorten time-to-market, gain market share and speed up formulation research.